Organization membership is the one thing Claude checks when it connects a member to a supported app with no sign-in screen. Three things fall outside that check: single sign-on (SSO), multi-factor authentication (MFA), and the connector's own sign-in rules. Anthropic states this limit for Claude auto-connect, the feature that admins on eligible Team and Enterprise plans can enable per connector.